The Usage and Cost API (`/v1/organizations/usage_report/messages` and `/v1/organizations/cost_report`) has legacy status on Claude Platform. It remains supported for Claude Console organizations, and it returns their usage and cost reports. Anthropic directs new integrations to the Usage and Cost Analytics API instead. That API is in beta, and it offers more dimensions for grouping and filtering usage and cost than the legacy endpoints do.